Freeing a founder's attention for decisions that nobody else can make, without taking the founder out of the company, is the purpose of the operational systems a startup builds at Launch. Earlier, in the Idea and MVP (minimum viable product) stages, centering the startup on its founder is natural, since the work needs tight feedback loops and full situational awareness. A founder who keeps holding every thread into Launch turns into a bottleneck. This argument comes from Anthropic's "The Founder's Playbook: Building an AI-Native Startup."